Lena maintains a shared HTTP wrapper at a fintech company. The wrapper asks each new integration to declare which headers are mandatory and which are optional, and she is now registering the call that adds a teammate to a Claude Platform team space.

That call is the Claude API's Create Workspace Member endpoint, `POST /v1/organizations/workspaces/{workspace_id}/members`. For this endpoint, `anthropic-version` is an optional header of type string, so Lena marks it optional in her wrapper. When she does send it, she follows Anthropic's example request, which uses the value `2026-10-21`:

```bash
curl https://api.anthropic.com/v1/organizations/workspaces/$WORKSPACE_ID/members \
    -H 'Content-Type: application/json' \
    -H 'anthropic-version: 2026-10-21' \
    -H "Authorization: Bearer $ANTHROPIC_API_KEY" \
    -d '{"user_id": "user_01WxYzAbCdEfGhJkMnPqRsTu", "workspace_role": "workspace_developer"}'
```

The same example also carries `Content-Type: application/json` and an `Authorization: Bearer` header with the API key.